**Found an ID like `acen_01HXYZABCDEFGH` in a colleague's export from the Claude API. What kind of thing is it?**

It is a Claude Academy enrollment ID. An enrollment records one member's progress in one Claude Academy course, and these records come from List Academy Enrollments (`GET /v1/organizations/academy/enrollments`), a beta endpoint for Claude Enterprise organizations only. Each enrollment has an `id` with the `acen_` prefix and a `type` of `"academy_enrollment"`:

```json
{
  "id": "acen_01HXYZABCDEFGH",
  "type": "academy_enrollment"
}
```

That excerpt omits the record's other fields. Don't confuse this ID with the course's own ID, which is in `course_id` on the same record and starts with `acco_`.